**Editorial and creative search in the Getty Images MCP server: a comparison**

The Getty Images MCP server, an integration listed in the Claude marketplace on claude.com, handles two kinds of content. Its listing says that it helps users find a creative or editorial image or video, confirm usage rights, and license visuals that are premium, non-AI generated, and production-ready, all from a Claude conversation. The listing's tagline is "Search, license, and use premium visuals with ease."

Editorial content is imagery that matches real-world moments. Creative content serves brand-driven work. The four search tools split along that line and again between images and videos.

| | Editorial | Creative |
|---|---|---|
| Purpose | Matching real-world moments | Brand-driven creative work |
| Image search tool | `search_for_editorial_images_by_phrase` | `search_for_creative_images_by_phrase` |
| Video search tool | `search_for_editorial_videos_by_phrase` | `search_for_creative_videos_by_phrase` |

What the two sides share is the collection being searched. The listing states that the server can query Getty Images' full library, which spans photography, illustrations, and footage, and that a search can be made by keyword, event, date, or person.

For work tied to a brand, the listing describes an additional feature. Users can share their brand guidelines and find visuals that fit their palette, style, and tone.

A writer who needs footage of a particular event is making an editorial video request, which corresponds by name to `search_for_editorial_videos_by_phrase`. A marketer after a campaign image is making a creative image request, which corresponds to `search_for_creative_images_by_phrase`.